Sometimes the cost of a variant in an eval hillclimb, the round-by-round improvement of a Claude app, cannot be worked out from the run's files. Showing `$0` in that spot is ruled out on a custom results page built beyond `report.html`. The page says plainly that the figure is missing by printing "not measured" where the cost would go.